An organization without access to MCP tunnels sees no banner and no **Beta token** on the page of its research preview tunnel in claude.ai. After a leak, the choice of procedure then rests on the controls offered for the token. Rotation alone points to the **Beta token** procedure. A value that can be displayed points to the procedure for the "This is a beta tunnel" banner, which archives the tunnel permanently. The token in question is labeled **Tunnel token**.